**Environment variable references in a shared MCP server entry**

Claude Code can use an MCP server, a program that supplies tools, at different scopes. A server added with `claude mcp add --scope user` follows one developer into all of their projects. A server added with `--scope project` goes to everyone who clones the repository, through the committed file `.mcp.json`. Sharing raises a question that user scope doesn't: how does one file serve many developers who each have a personal API key?

The answer is a reference of the form `${NAME}` in the entry's `env` field. Here is a complete entry for a stdio server named `rooms`, which `uvx` starts with version 2.4.0 of the MCP Python SDK:

```json
{
  "mcpServers": {
    "rooms": {
      "type": "stdio",
      "command": "uvx",
      "args": ["--from", "mcp[cli]==2.4.0", "mcp", "run", "path/to/server.py"],
      "env": { "ROOMS_API_KEY": "${ROOMS_API_KEY}" }
    }
  }
}
```

`command` and `args` together form the start command, and `env` names the variable without holding any key.

Consider two teammates with the same file. Ana set `ROOMS_API_KEY` in her shell before starting Claude Code. When her session starts, Claude Code replaces `${ROOMS_API_KEY}` with her key, and the server receives that key. Ben never set the variable. His copy of the server receives the characters `${ROOMS_API_KEY}` as plain text in place of a key. Ben can spot the gap by running `claude mcp list`, which shows him the warning `Missing environment variables: ROOMS_API_KEY`.